**Who was it at HubSpot who said Claude has good taste, and what did they mean?**

That was Kipp Bodnar, Chief Marketing Officer at HubSpot. His exact words in the company's Claude case study were: "One of the things we love about Claude is that it has really good taste, and marketing's all about taste." He followed the remark with a comment on writing ability: "The Claude models have always been very strong at writing, whether it be writing code or writing prose." Both statements are Bodnar's opinion, given while HubSpot's marketing team was using Claude projects and artifacts to create content.